**`ENABLE_TOOLS` (guided demo, stage 1)**

`ENABLE_TOOLS` is the toggle turned on at stage 1 of the Agent SDK Workshop's guided demo, an exercise that runs one agent on one task across stages 0 to 3. The participant flips it in `config.py` and re-runs the demo. It brings in two primitives of the Claude Agent SDK for Python, `@tool` and `mcp_servers`, and the result is that the agent can look things up.